Claude Enterprise organizations include some people who can't use Sign in with Claude (beta) to log in to a developer's application. The limit applies even to a person who signed up with Claude earlier. For that reason, a developer should give every account in the application another way to log in besides the Claude option.